**`depth` versus `pending`: aren't both just "waiting work"?**

*New to this. The self-hosted Claude Managed Agents queue stats give two counts that sound identical to me.*

They describe different stages. An item counted in `depth` is waiting for a worker to claim it, so `depth` is the number for sizing your worker fleet and for backlog alerts. An item counted in `pending` has been claimed by a worker but not yet acknowledged.

Because the worker helpers acknowledge each item before they process it, `pending` hovers near zero when things are healthy. Alert when it stays non-zero over time: that pattern points to a worker that stalled between claiming and acknowledging. Both fields come from the beta endpoint `GET /v1/environments/{environment_id}/work/stats`.